**I uploaded a spreadsheet through the Files API and the agent turned it into a report. Which one survives if I delete the Claude Managed Agents session?**

The spreadsheet does. Claude Managed Agents (beta) treats files according to where they came from. Anything you uploaded through the Files API is unaffected by session deletion. The report was produced by the session, so it is scoped to that session and is permanently deleted along with the session's filesystem. Download it before you delete, after confirming that it shows in the session's file list. The session's memory stores, vaults, skills, environment and agent are independent resources, and the deletion leaves all of them as they were.